On an interactive TTY, the experimental `mcpdo` client sends a command with no connection name to the most recently used connection. Switching that default to another open Model Context Protocol (MCP) connection doesn't require any request to the server. One command changes the setting with no server traffic, taking the connection's name as its argument: `mcpdo connections/use <name>`.

```bash
mcpdo connections/use my-server
mcpdo tools/list
```